# Work done for you when calling Claude from Ruby

Three features of the Anthropic Ruby SDK remove a chore from application code that calls the Claude API. Each has a condition attached.

The first concerns the shape of arguments. A system prompt is passed as an array of text blocks under the keyword `system_:`, whose trailing underscore keeps it from shadowing `Kernel#system`. Thanks to the SDK's `OrHash` type alias, those blocks can be plain hashes like `{ type: "text", text: instructions }`.

The second concerns prompt caching. A `cache_control` marker can be written into a block by hand, but `messages.create` also takes `cache_control:` at the top level. In that position it is auto-placed on the last cacheable block, and the developer picks no block at all.

The third concerns refusals. A refusal fallback sends a refused request on to another model, and the provider determines who performs that step. With server-side support, the request carries a `fallbacks` parameter on the beta messages call. Without server-side support, `fallbacks` is left out and the SDK does the retrying. That arrangement needs one setting on the client and one on every call:

```ruby
# passed when the client is created
middleware = [Anthropic::BetaRefusalFallbackMiddleware.new([{ model: provider_fallback_id }])]

# passed on each client.beta.messages call
state = Anthropic::BetaFallbackState.new
client.beta.messages.create(
  model: provider_model_id,
  max_tokens: 16000,
  messages: messages,
  request_options: { fallback_state: state }
)
```

The first value goes to the client as its `middleware:` argument. The middleware's own argument is an array of model hashes, and the ID inside must be the one that the provider uses. The `state` object is created once for a conversation.